**Hi! Our marketplace repo is public, but one plugin entry points at a second GitHub repo that's private. Validation can't seem to find that one. Doesn't it use our organization's GitHub access?**

It doesn't. In the Plugins API for Claude Enterprise, `validate_repository` reads the repository anonymously. Plugin sources that live on GitHub but outside the repository are also read anonymously, and that holds for both `validate_repository` and `validate_archive`. An anonymous reader can't see private content, so validation reports a private repository or a private plugin source as not found. It can also report that a GitHub sign-in is needed, using the code `marketplace_repo_sign_in_required`.

Uploading a `.zip` to `validate_archive` helps when the marketplace repository itself is private. It won't help in your case, because the external private source is still read anonymously.